**Which interfaces handle in-meeting chat on Windows**

Sending a chat message with the Zoom Windows Meeting SDK means passing two wide strings, a receiver and the content, to `SendChatTo(const wchar_t* receiver, const wchar_t* content)` on `IMeetingChatController`. Incoming messages arrive as an `IChatMsgInfo*` in `onChatMsgNotification(IChatMsgInfo* chatMsg)`, a callback of `IMeetingChatCtrlEvent`. The controller's `SetEvent(IMeetingChatCtrlEvent* pEvent)` links the two. The Zoom plugin's architecture guide says these declarations live in the header `meeting_chat_interface.h`.

```cpp
virtual void onChatMsgNotification(IChatMsgInfo* chatMsg) = 0;
virtual SDKError SendChatTo(const wchar_t* receiver, const wchar_t* content) = 0;
```